Claude Managed Agents is Anthropic's managed agent infrastructure on the Claude Platform, and it was in beta in October 2026 when Shahboz Ibragimov of Anthropic's Japan team described moving his agents to it. His reason was that he wanted each agent defined once, in one place, with every change visible. Before the move, the same skill was being edited from many different chats. Sharing was also awkward: teammates got a zip file of skills and Markdown files, had to upload it to Claude, and then had to answer setup questions.